# How to enable per-message effort on Claude

Per-message `effort` changes the effort setting within a conversation, through the `output_config` of a system message. It is a beta on the Claude API, Claude Platform on AWS, Amazon Bedrock, Google Cloud Vertex AI and Microsoft Foundry.

**1. Pick a supported model.** The list is Claude Fable 5.2, Fable 5.1, Mythos 5.2, Mythos 5.1, Opus 5.6, Opus 5.5, Opus 5, Sonnet 5.6, Sonnet 5.5 and Haiku 5.5.

**2. Check the thinking setting.** Two of these models take per-message effort only while thinking is on. Claude Sonnet 5.5 returns a 400 when it is combined with `between_tools`, and Claude Haiku 5.5 returns a 400 when it is combined with `disabled`.

**3. Confirm that your platform covers the model.**

| Platform | Coverage |
|---|---|
| Claude Platform on AWS | Excludes the Mythos models |
| Claude in Amazon Bedrock | Claude Fable 5.1, Mythos 5.1, Opus 5.5 |
| Bedrock InvokeModel API | Claude Opus 5.6, Sonnet 5.6, Fable 5.2, Mythos 5.2, Fable 5.1, Opus 5.5 |
| Microsoft Foundry | Every model in step 1, with Claude Opus 5.6 and the Fable and Mythos models on Hosted on Anthropic deployments only |

**4. Send the beta value.** It is `mid-conversation-output-config-2026-07-01`. On the Claude API and Vertex AI, any organization that sends the header can use the feature. With Bedrock InvokeModel, the value goes in the request body instead, as in this fragment:

```json
{
  "anthropic_beta": ["mid-conversation-output-config-2026-07-01"]
}
```

**5. Set the effort.** Add a system message whose `output_config` carries the `effort` that you want.

The two Bedrock rows in step 3 overlap only on Claude Fable 5.1 and Claude Opus 5.5. Claude Mythos 5.1 appears for Claude in Amazon Bedrock but not for InvokeModel, so recheck the model when code moves between those two paths.